**Q: What use cases does the Zoom plugin for Claude suggest for the Probe SDK?**

Five. The Zoom plugin is a partner-built Claude plugin for planning, building and debugging Zoom integrations, kept in Anthropic's knowledge-work-plugins repository on GitHub. Its probe-sdk skill lists these high-level scenarios for the Zoom Probe SDK, which runs diagnostics and produces a report:

1. Meeting Pre-Join Readiness Gate
2. Video Session Quality Predictor
3. Support/Triage Diagnostic Capture
4. Managed Device Certification
5. Incident Response Validation

The first two pair Probe diagnostics with the Meeting SDK and the Video SDK. The other three apply them to helpdesk tickets, to an approved browser/device matrix, and to outage or performance alerts.